**Why `*.example.com` does not cover `example.com` for a vault credential**

A wildcard host entry like `*.example.com` covers every subdomain of `example.com` and leaves out the bare `example.com`. Ordinary entries are compared with the request host for an exact match. These rules govern the hosts of outbound requests into which an Anthropic vault credential's secret is substituted. The list they apply to is `allowed_hosts`, which the public beta Anthropic Terraform provider exposes as `auth.environment_variable.networking.limited.allowed_hosts` on the `anthropic_beta_vault_credential` data source.

```
*.example.com   matches any subdomain of example.com, not example.com
```